When Hannah, a museum educator, created a Claude project for exhibit labels, she typed this into the description field: "Labels for the fossil hall. Keep everything under 60 words and readable for children." Claude's drafts keep coming back long and written for adults, and she can't tell why her rule is being ignored.

The rule is in the wrong field. Claude does not directly see a project's description. That short text is there for people: it helps the user and any teammates understand the project's purpose. What shapes Claude's behavior is the project instructions, which apply to every conversation in the project. Hannah should leave a brief summary in the description, click "Add" or "+" next to "Instructions," enter the word limit and reading level there, and click "Save instructions."